**Error codes of Delete Skill Version (Claude API)**

Delete Skill Version, the Claude API endpoint at `DELETE /v1/skills/{skill_id}/versions/{version}`, has two listed error codes, both with HTTP status 400:

- `claude_code_key_creator_not_member`
- `organization_on_hold`

Each code is the value of `error.details.error_code` in the response body. These two are not the only possible failures, since the endpoint can also return the general HTTP errors that any method can return.